Hector's auto repair shop pays staff more than once a month through QuickBooks Payroll. Preparing his first close with Claude, he sees only one pay run come back and asks where the others are.

For QuickBooks Payroll, the month-end-prep skill in Anthropic's Small Business plugin uses this read:

```
qbo_payroll_get_company_last_payroll_run
```

It returns the most recent run with its totals. Runs from earlier in the month are in the payroll summary export, so that export is where Hector's other runs are found. The close checks the month's payroll totals against the ledger's payroll expense, and the latest run alone would not cover his month.

One caution from the skill applies to him directly: confirm the field names before the first close.